`mcp_oauth`, `static_bearer` and `environment_variable` are the credential types used by Vaults in Claude Managed Agents (beta). A vault stores credentials for agents, such as authentication for MCP servers and API keys for CLIs and SDKs. In the SDK, calls under `client.beta.vaults.*` get the required `managed-agents-2026-04-01` beta header automatically.